Failure cases deserve the closest attention when a developer wants to improve an agent. Anthropic's advice is to study the output carefully, take the agent's point of view, and ask whether it has the right tools for the job. Testing of this kind should come once the loop of gathering context, taking action and verifying work has been run a few times. Anthropic gave this recommendation in its September 2025 article on the Claude Agent SDK.